**Do I have to switch on each browser action one by one? I figured everything starts off until I opt in.**

It's mostly the reverse. In the Claude API's browser use tool (`browser_toolset_20260801`), each member tool has an `enabled` field under `configs` that controls whether the member is offered to Claude, and the default is `true`. A bare entry already gives Claude 27 members, including `navigate`, `read_page`, `left_click`, and `screenshot`.

Only four optional members default to `false`:

- `javascript_exec`
- `file_upload`
- `read_console`
- `read_network`

To offer one of those, set it explicitly, for example `"configs": {"read_network": {"enabled": true}}`, and do so only when your executor (the code that runs Claude's browser calls) implements it and the task needs it. Setting `"enabled": false` on a default member withholds it.